The `/apollo:prospect` skill of the Apollo plugin for Claude Code and Cowork has a rule for vague input. When the ideal customer profile (ICP) is too loosely described, the skill instructs Claude to ask 1-2 clarifying questions before proceeding. The minimum it needs is a title or role, together with either an industry or a company size.